**Questions and answers about the Neon plugin for Claude**

*Which agent skill does the Neon plugin name for database work?*

The skill is called `neon-postgres`. The Neon plugin's page in the Claude marketplace says that Neon projects and databases are managed through this agent skill together with the Neon MCP Server.

*Is the plugin limited to databases?*

No. The marketplace listing presents the plugin as a way to manage a Neon backend, and it names more than a Postgres service. Besides Lakebase Postgres, it lists Managed Better Auth, Realtime, Object Storage, Functions, the Data API, and AI Gateway, which makes seven services in all.

*What does a user manage that backend with?*

Two things, by the listing's account: the Neon agent skills and the Neon MCP Server. A user who wants to manage a Neon backend can find the plugin in the Claude plugin marketplace under the name Neon.

*A team's Neon backend uses Object Storage and Functions. Does the listing mention them?*

Yes, both are among the services that the listing says the plugin covers. The same holds for a backend that uses Realtime, Managed Better Auth, the Data API or AI Gateway.

*Does the Neon MCP Server matter for projects and databases as well as for the wider backend?*

The listing names it for both. It is paired with the Neon agent skills for backend management, and with the `neon-postgres` skill for projects and databases.